**Q: In the claude-quickstarts browser tool, I take it filling a form field always means clicking into it and typing key by key?**

It doesn't. The browser-use-demo in Anthropic's claude-quickstarts repository has a `form_input` action that sets a form element's value directly. It requires two parameters: `ref`, the identifier of the element, and `value`, the value to set. Two other web-specific actions also work directly on the page. The `scroll_to` action scrolls an element into view and requires a `ref`. The `execute_js` action runs JavaScript in the page context and requires text containing the JS code. Refs come from `read_page`, which returns the DOM tree with element refs. Computer use offers none of these three actions.